Lena is building a customer portal for a furniture retailer and wants a Zoom meeting to sit inside one panel of the page. She has to decide how small and how large that panel may become in each layout.

The HD Video Resolution guide in the partner-built Zoom plugin, from Anthropic's knowledge-work-plugins repository, lists size constraints for the Zoom Meeting SDK's Component View in three view types:

| View type | Minimum | Maximum | Aspect ratio |
|---|---|---|---|
| Speaker | 240 × 135 | 1440 × 810 | 16:9 |
| Gallery | 720 × 411 | 1440 × 720 | 16:9 |
| Ribbon | 240 × 135 | 316 × 720 | Variable |

Speaker and Ribbon views share the 240 × 135 minimum, while Gallery view needs at least 720 × 411. Ribbon view stays narrow, at most 316 wide, and is the only one without a fixed 16:9 ratio. If Lena's panel must offer Gallery view, it cannot go below 720 × 411.